The chat server behind a neighbourhood tool-lending app already uses the Anthropic Python SDK's async client. A contributor has pasted in a function from an older synchronous script, decorator included, and asks whether it can stay as written.

It needs two edits. The SDK's beta tool runner, which executes functions when Claude calls them, has a decorator for each style. `@beta_tool` goes on an ordinary `def` function. When the async client is in use, `@beta_async_tool` replaces it and the function is declared with `async def`.

The pasted version:

```python
@beta_tool
def count_drills(branch: str) -> str:
    """Count drills available to borrow.

    Args:
        branch: Name of the lending branch
    """
    return str(4)
```

The version for the async client:

```python
@beta_async_tool
async def count_drills(branch: str) -> str:
    """Count drills available to borrow.

    Args:
        branch: Name of the lending branch
    """
    return str(4)
```